Minutes after a consulting firm's Owner finishes choosing which labeled content Claude should leave unread, a consultant tests it. He has had Claude for PowerPoint open since morning, and Claude still reads a deck carrying one of the chosen labels.

The likely explanation is that he hasn't restarted the add-in. With sensitivity label blocking, a public beta for Claude Enterprise plans announced on November 18, 2026, an organization picks Microsoft Purview sensitivity labels and Claude won't read the content of Microsoft 365 files and email that carry them, on a best-effort basis. In the Claude add-ins for Word, Excel, PowerPoint, and Outlook, blocking starts only after people close and reopen them. The consultant should close Claude for PowerPoint and reopen it, signed in with an account in the firm's Claude organization, and colleagues with add-ins open need to do the same.